**The `/claude-api` skill in Claude Code 2.1.354**

`/claude-api` is a skill in Claude Code that was updated in version 2.1.354, released December 21, 2026. The update covered Claude Opus 5.6 and Claude Sonnet 5.6, with migration guidance and prompting guidance. The skill was also updated to offer a one-line install of the `ant` CLI on Linux, WSL and macOS.